# Design note: refusals and fallback models under auto-resume

This note covers a streaming chat interface built on the Anthropic TypeScript SDK with the beta `betaAutoResumeMiddleware`, which resumes turns that stop early and delivers them as one response.

**Refusal handling.** `betaRefusalFallbackMiddleware` cannot run alongside `betaAutoResumeMiddleware`. Refusals are therefore handled with the `fallbacks` request param, where it is available. That coverage has a boundary: once a turn resumes, fallbacks are no longer tried.

**Repeated text on screen.** With auto-resume on, a fallback model starts the text again and does not continue from where the earlier model stopped. Text that came before the `fallback` block can show up a second time after it. The interface handles this in three steps:

1. It listens for `contentBlock` as well as `text`, because the `text` event does not include the `fallback` block.
2. When that block arrives, it clears the reply's displayed text back to the last tool result.
3. It sends the history back to the API unchanged. Only the display is edited.

**Token reporting.** `usage` is the total for the turn, but when more than one model served the turn it covers only the last one. The reporting code reads `usage.iterations`, which covers every model. Sizing decisions also account for the fact that `max_tokens` and `timeout` apply to each request and not to the turn as a whole.

**Per-call exceptions.** A call that needs different resume limits passes another `betaAutoResumeMiddleware` instance in the `middleware` request option, and the last instance wins. A call that should not resume at all passes `resumption: { type: 'disabled' }`.